**QuickBooks report mapping in report-builder**

The report-builder skill in Anthropic's small-business plugin assigns each metric family to a particular QuickBooks report. Revenue by location or class comes from the Profit and Loss report (P&L) with a class or location split. Cash position comes from the balance sheet, sales by product from the sales by product summary, and payroll expense from the P&L's payroll lines. Accounts receivable (AR) aging comes from the AR aging summary, and that call is always constrained.